`oncall-init` is the first step in the suggested rollout of the claude-tag-oncall plugin for @Claude in Slack, but the rest of the rollout does not depend on it. The handoff, sitreps (situation reports during an incident) and `incident-investigate` also work when setup has never been run. If it hasn't been done, the other skills offer the setup once.